A data engineer's cost dashboard for the Claude API prices every token written to the prompt cache at one rate, although 5-minute and 1-hour writes are priced differently. He needs the counts separated by how long the cache entry lives, known as its TTL.

Cache-write tokens may be split by TTL inside `usage.cache_creation`, as `ephemeral_5m_input_tokens` and `ephemeral_1h_input_tokens`. Because the split may be absent, his code should fall back to the aggregate `usage.cache_creation_input_tokens`. The Claude Cookbook notebook "Cost Optimization on the Claude API" does it this way with the Python SDK:

```python
cc = getattr(usage, "cache_creation", None)
w5m = getattr(cc, "ephemeral_5m_input_tokens", 0) or 0
w1h = getattr(cc, "ephemeral_1h_input_tokens", 0) or 0
if not (w5m or w1h):
    w5m = usage.cache_creation_input_tokens or 0
```

When neither split value is present, the notebook assigns the aggregate to `w5m`, so those tokens are billed as 5-minute writes.